# The token subject in Claude Tag gateways

A Claude Tag identity token carries a subject, its `sub` claim, that identifies one agent. The subject has this form:

```
wimse://identity.anthropic.com/org/<YOUR_ORG_ID>/agent/<AGENT_ID>
```

The organization ID is the `org_` segment, and agent IDs are `cagt_` IDs. Everything up to and including `/agent/` is common to an organization's agents and is called the Subject prefix.

An administrator finds part of this information in Claude Tag admin settings. The **Connect a gateway** dialog there displays the organization's **Subject prefix**, `wimse://identity.anthropic.com/org/<YOUR_ORG_ID>/agent/`, together with the **Control subject** that the connection check uses. The console does not list agent IDs.

The custom gateway sample in the GitHub repository anthropics/claude-tag-wif-gateway-sample fills that gap through its authorization log. The log records the subject of every request whose token verified, including requests that the gateway rejects because no mapping covers them. An agent that the gateway does not yet know has its first request rejected with 403, and its full subject can then be read from the log.

Agents of other organizations can appear in the same log. A subject therefore belongs in `config.yaml` only if it starts with the Subject prefix shown in the dialog, and subjects that were pinned from the log earlier should be checked the same way and removed if they do not match.

A checked subject becomes an exact-match entry under `principals` in `config.yaml`, mapping it to a principal, an identity in the operator's own system. Pinning exact subjects is the sample's default check and its strongest. A pinned entry has to be updated when its channel is recreated.